**Is there a status somewhere that confirms OAuth through our MCP tunnel is right?**

*We're on Claude Enterprise. The tunnel is running and the Owner's connector form saved without complaint, so my manager says we're finished. I'd like something firmer.*

A saved form only means that the values were accepted. The confirmation is the connector's status in claude.ai. A member connects the connector, signs in with your identity provider (the MCP server's OAuth authorization server), and approves access. With a correct setup, the connector then shows as connected.

Both steps count: the status comes after sign-in and after approval. Run the attempt from your own connector settings, on a device that can reach the authorization endpoint. When the connector doesn't show as connected, match the symptom against the sign-in troubleshooting entries for MCP tunnels.